**What doesn't travel from the device to the SSH host**

The CA certificates and proxy settings of the user's device stay behind when Claude Code runs on a remote machine, and so do any `AWS_*` and `GOOGLE_*` variables in the user's shell. The inference endpoint's address does get passed. As a result, the remote machine must be able to reach the endpoint over a route of its own and must trust its certificate. Pointing at a gateway on the device's `localhost` isn't an option, since that is refused. These limits belong to SSH remote sessions in Claude Desktop on third-party (3P), available from version 1.40609.0.